Deciding which security findings to address first, and then checking that the fixes hold, is a sequence described on one Claude marketplace listing. For the first part, it offers exploitability data along with proof-of-exploit context, intended to help users focus on "what actually matters." For the second part, verification tests are run to validate the fixes. These claims come from the listing for the Horizon3 NodeZero plugin.